Three new developers start on Monday, and their team lead expects to lose weeks while they learn their way around the code. He looks for evidence that this ramp-up period can shrink. Anthropic's case study on Augment Code reports that Augment, using Claude on Google Cloud, accelerated developer onboarding from weeks to 1-2 days. Guy Gur-Ari, Augment's Chief Scientist, put it this way: “Tasks that would take weeks for a developer to learn can now be completed in a day or two.” One Augment feature relevant to newcomers is contextual code understanding, in which developers chat with their codebase to grasp unfamiliar areas quickly. The timing figure is what the case study reports for Augment.